**Worked example: copy-editing one line of a Clinical Trial Forecast report**

Copy-editing is one of the prompts that receive the report style guide of the clinical-trial-forecast skill, found in Anthropic's anthropics/life-sciences repository. The narrative, appendix, summary, condensing and claim-ledger edits receive it too. It is placed before the task instructions and overrides everything else in the prompt. Claude is told to sound like a careful human analyst explaining the case to a colleague.

Consider this illustrative draft line:

> Notably, registration of the trial → our adjustment of the effect [estimate]; risk remains; is that enough? Verified: correct.

The guide identifies these faults:

- "Notably" is a filler adverb, banned alongside "critically" and "importantly".
- "Registration" and "adjustment" are nominalisations that should become verbs, in active voice with a named actor.
- The arrow does the work of words, and `[estimate]` is a machine tag, like `[derived: …]` and `[reported: …]`.
- The semicolons chain three clauses when two is the maximum.
- The closing question is rhetorical.
- "Verified: correct" is a self-audit line. Misread checks belong to the verification pass, where an error is fixed or dropped and never annotated.
- "Risk remains" fails the risk test, since a reader cannot say in one sentence what would go wrong in the trial.

A repair gives each idea its own sentence:

> The sponsor registered the trial. We adjusted the expected effect, and the adjustment is our estimate. The risk is that the observed effect is too small for the trial to meet its goal.

Length is checked last. The ceiling is 30 words per sentence, with a section mean under 22 words and asides of at most eight words. Lists of more than three items become sub-bullets or tables. These hard limits take precedence over the preferred 12–22 words, or 18–30 for evidence sentences.